`2026-10-21` names a Claude API version released on October 21, 2026. The client releases of that day sent it by default:

| Client | Version |
|---|---|
| Python SDK | 2.0.0 |
| TypeScript SDK | 1.0.0 |
| C# SDK | 13.0.0 |
| Go SDK | 2.0.0 |
| Java SDK | 3.0.0 |
| PHP SDK | 1.0.0 |
| Ruby SDK | 2.0.0 |
| `ant` CLI | 2.0.0 |